**Workspace settings updated.** is the message the Claude Console shows after a customer-managed encryption key (CMEK) is attached to a Claude Platform workspace, an irreversible action. It follows two clicks: **Save**, and then **Confirm** once the checkbox acknowledging the CMEK documentation is selected. Before those, you choose the workspace in the top dropdown of the Data retention page and the key itself under **Encryption key**.